"New conversations only" is the rule for rolling out prompt changes on Claude Fable 5.2. It covers text added to a system prompt, changes to a tool description, and lines removed from the system prompt or from the notes and rules that agents carry. The reason is the prefix check: a stored conversation resumed after `system`, `tools`, or an earlier message has changed can fail it, and a failing request gets a 400 error.